`ver` is the claim that tells you which version of Microsoft Entra token an Azure workload is presenting for Claude API Workload Identity Federation. A value of `1.0` marks a v1.0 token, which needs different settings from v2.0. One difference is the location of the client ID: v1.0 carries it in `appid` rather than `azp`. This matters because an Anthropic federation rule that matches on a claim missing from the token can never pass.